Long checklists tend to yield fewer novel bugs when a frontier model searches code for vulnerabilities, because prescriptive prompting reduces its creativity. What helps is a simpler prompt paired with on-demand context: past scan results, architecture docs and the threat model. An agent that understands the trust boundaries and how the system is actually deployed can better identify vulnerabilities specific to that system. Anthropic stated this finding in May 2026 in "Using LLMs to secure source code," its guide to securing code with Claude Opus.